A brewery's online shop uses Claude to suggest food pairings. The developer rewrites the prompt each season, and each time he rebuilds his quality checks from memory because the old test cases sat in a scratch folder he deleted.

An eval, meaning a set of input examples plus a runner and a grader, is useful only if it can be rerun: on the next model, on next quarter's traffic, after the next prompt rewrite. For that reason `/claude-api build-eval` ends by asking what to do with it and recommends committing it. The recommended commit holds the runner, inputs, grader and `.claude/hillclimb/<flow>/` minus `traces/`, with a message naming the flow and the baseline score. After the autumn rewrite he can run the same cases again.

The workflow also offers "Don't commit". That choice fits a one-off eval with no planned rerun, which is not his situation.